# Worked example: one credential for one channel in Claude Tag

An admin wants Claude to call `api.example.com` from the Slack channel `#billing-ops`, always with the same credential. In Claude Tag, access applies at a scope: **Slack** (every connected workspace and channel), a workspace, or a channel.

**Choosing the page.** The admin goes to `claude.ai/admin-settings/claude-tag`, opens the **Channels** tab under **Claude's access**, and selects the `#billing-ops` page. The choice matters because a credential connected from a channel's or workspace's page is added only there. Connected from the **Slack** page, it would apply everywhere.

**Adding the connector without a bundle.** Under **Claude's access**, the admin selects **Add**, then **Connector** (the menu also offers **Repository**, **Plugin**, and **Skill**). The dialog opens on its **Connectors** tab. Connectors already on the **Claude's connectors** tab come first, and the admin picks the service under **Connect new**.

**Finding a second credential.** The channel's credential is limited to certain paths, and a workspace bundle also carries a credential for `api.example.com` that covers the rest of the host.

| Request | Credential used |
| :- | :- |
| A path the channel's credential covers | The channel's |
| A path only the workspace's credential covers | The workspace's |
| A covered path where the channel's credential gets `401` or `403` | The channel's, with no retry on the workspace's |

The second row defeats the goal. To hold a channel to one credential for a host, credentials for that host must be attached only at the channel's own scope, so the admin takes the host's credential off the workspace. The third row shows that the workspace credential never served as a backup, since Claude does not fall back after a failure.